**Adding presentation tools and memory routes in commerce-agents**

A deployment of the anthropics/commerce-agents shopping agent may want presentation tools of its own, or its own routes for reading and deleting memory. For the first, its `PresentationExtension`s are added to the end of the `ShoppingAgent` tool array by `extra_presentation_tools`. For the second, the host works through `agent.memory.store`, where `agent` is the `ShoppingAgent` instance from `shopping_agent_runtime` and the deployment's `MemoryRuntime` is exposed as `agent.memory`.